The `general-comms.md` guide, part of the internal-comms skill in Anthropic's anthropics/skills repository, lists four steps for Claude to take before writing an internal company communication that fits none of the standard formats (3P updates, newsletters or FAQs). Claude is to ask the user about their target audience, understand the communication's purpose, clarify the desired tone and confirm any specific formatting requirements. For tone, the guide names formal, casual, urgent and informational.